**Q: If a state has no weather alerts, the Ruby MCP server's `get_alerts` returns an error, right? I've been coding my client that way.**

That assumption needs changing. In the Model Context Protocol (MCP) weather tutorial's Ruby server, having no alerts is a normal result. The structured content holds an empty `alerts` array, and the text says so in a sentence:

```ruby
text = if alerts.empty?
  "No active alerts for #{state_code}."
else
  alerts.map { |alert| format_alert(alert) }.join("\n---\n")
end

MCP::Tool::Response.new(
  [{ type: "text", text: text }],
  structured_content: { alerts: alerts }
)
```

`state_code` is the upcased two-letter state code, and `format_alert` is a helper that turns one alert into text. The tool reports an error only when it can't get usable data from the National Weather Service, with the message "Unable to fetch alerts for #{state_code}."